Before moving to another department, a logistics coordinator unlinks his Slack account from Claude and tells the Slack admin that his private chats with Claude are now gone. The admin wants to check whether that is right.

It is not. In Claude Tag, Claude's presence in Slack, a direct-message transcript and the notes Claude keeps for that conversation are tied to the workspace the member messaged Claude from. Three events delete them:

- that workspace is disconnected from the Claude organization
- the app is uninstalled from that workspace (on Enterprise Grid, an uninstall doesn't always delete the data)
- the Claude organization is deleted

Three other actions leave them stored: the member selecting **Disconnect** in Slack, the member's Claude account being deleted on a Team or Enterprise plan, and an Owner turning off direct messages. The coordinator's **Disconnect** removed his account link, and his earlier conversations and notes stayed.